**New to Claude Platform on AWS. What do I enable to audit Files API requests, and is it the same on Google Cloud?**

Each cloud platform uses the provider's own logs, and you need to turn them on. For Claude Platform on AWS, enable AWS CloudTrail data events. For Claude Models on Google Cloud (Anthropic managed), enable Data Access logs in Cloud Audit Logs.

The Google Cloud option has a gap: its Data Access logs can miss actions taken in the Claude Console. To cover those, turn on the Compliance API and read its Activity Feed, which records file uploads, content downloads and deletions. The feed captures nothing from periods when the Compliance API is off.